**Q: I had a `PostToolUse` hook in my Claude Code settings that swapped in my own plan when plan mode ended. It has no effect in my cloud scheduled tasks anymore. Did I break something?**

Your hook likely isn't at fault. Claude Code 2.1.323 (November 12, 2026) changed cloud scheduled tasks so that a `PostToolUse` hook, one that runs after a tool call, can no longer replace the plan in the result of `ExitPlanMode` when the hook comes from your own settings. The change was stated for cloud scheduled tasks and for hooks defined in the user's own settings, which is exactly your setup.